After moving a hotel's website to a new design, web developer Aiko suspects that something broke along the way, but she doesn't know which pages are affected or whether they load slowly. The Ubersuggest plugin for Claude includes site audits for this kind of check. As its marketplace listing describes it, a user can run a crawl of their site (an automated pass through its pages), track the crawl's progress, and get the list of technical issues along with the affected URLs. The plugin also offers PageSpeed performance audits. Aiko would connect her Ubersuggest account, ask Claude in plain language to start the crawl, check on its progress, and then request the issues and URLs. For the loading question, she would ask for a PageSpeed audit. Access follows her Ubersuggest plan limits.